On the train, Hana started a Claude Code cloud session to refactor a billing module. Back at her desk, she would like to keep going on her own laptop without explaining the whole task again in a new conversation.

A cloud session can be continued locally with the `--teleport` flag of the `claude` command, followed by the session's ID:

```
claude --teleport <session id>
```

Hana does not need to memorize this. Claude Code 2.1.223 (August 6, 2026) added a `/teleport` hint in cloud sessions that shows how to continue locally with that command. She reads the hint in the cloud session, runs the command in her laptop's terminal with her session's ID in place of `<session id>`, and carries on with the refactor there.